**Include your connectors: limit, order, and readiness**

**Include your connectors** is a choice the Claude Console might display while you publish a sign-in-with-Claude OAuth app (beta). You select up to 10 connectors whose servers use the app's client ID, and the Console submits them right after the app. Test each connector beforehand. Because Anthropic can turn on the **Continue with Claude** dialog box as soon as it approves the app, use this option only if you can show your sign-in button to everyone once the app's status is **Active**.